**Q: Skeptical question: is the claim that model switches don't fail preserved-thinking requests just theory, or did anyone see it on real models?**

It was observed on the Claude API. The behavior of replayed `thinking` blocks across a model switch was seen with four models: `claude-opus-5`, `claude-opus-5-5`, `claude-fable-5` and `claude-fable-5-1`. The observations cover both modes of `prefix_mismatch_behavior`, which are `"error"` and `"drop_block"`. Anthropic's Preserved thinking documentation page states the same rules, so the observed behavior and the documented behavior agree.

The finding that a switch doesn't fail a request is dated 2026-09-03. Read the Preserved thinking page for the current rule, and see its part titled "Which model switches keep the reasoning on the Claude API" for which models read which blocks.